**The `--approve-harness` stop**

`--approve-harness` is the approval that an eval run waits for in the `/claude-api hillclimb` loop, which iterates on a Claude-powered app against a fixed eval. The stop is triggered when a round's patch touches any path listed under `harness_paths` in the loop's state file, `_state.json`. A round in that situation is not run unattended. The user is shown the diff, and the loop waits for their OK before the run goes ahead.